Updating the request headers of an Anthropic telemetry destination takes two edits in Terraform, whether a header is being added, altered or dropped. The first is to the `headers_wo` map. The second is to a companion number, whose value is arbitrary and never reaches the API. When that number changes, the Anthropic Terraform provider sends all configured headers in place and removes any header not in the configuration. On `anthropic_telemetry_destination` the number is `headers_wo_version`.

```terraform
headers_wo_version = 2
```